A staff engineer at a telecom provider is writing internal standards for where an assistant's instructions should live. He wonders whether to record today's thresholds as permanent or mark them for review.

Anthropic's September 2, 2026 guide to commerce agents gives placement advice, such as its starting point that anything relevant to a third or more of traffic goes in the system prompt and the rest goes in skills. It also observes that the limits underneath such rules move. In its words, "As models get smarter, they also handle longer context, more skills, and more tools, so the limits behind today's placement rules loosen with each model generation."

The placement rules therefore reflect limits as they stood when the guide was written. He can date his standards and revisit them when a new model generation arrives.